**Which edit holds when an admin and a script touch the same channel?**

On Monday an admin rewrites a Slack channel's instructions for Claude in claude.ai. On Tuesday a deployment script sends different instructions for that channel. The script's text applies, purely because it arrived last; had the order been reversed, the admin's text would stand. An edit made in Slack is treated identically. This later-change-wins rule governs Claude Tag settings, whether a change comes from Slack, claude.ai, or the Claude Tag API, a beta that only Claude Enterprise organizations can use.